**Q: What happens, step by step, once I run /metrics-review in the Product Management plugin?**

The metrics-review skill in Anthropic's Product Management plugin lays out a workflow of five steps. Step one is gathering metrics data, either from a connected analytics tool or from you. Step two organizes the metrics into a hierarchy with a single top metric, health indicators and diagnostic metrics. In step three the skill has Claude analyze trends for each key metric and look for correlations between them. Step four generates the written review, including a scorecard table and recommended actions. The fifth and last step is follow-up, where Claude is told to ask about deeper investigation and offer further deliverables such as a dashboard spec.